A missing `python3` or a failed report refresh does not stop a business-rule review in the code-modernization plugin for Claude Code: the problem gets a one-line mention and the work continues, since the refresh is only a convenience. The refresh runs `python3 "${CLAUDE_PLUGIN_ROOT}/scripts/build_report.py" $system`, with `$system` as the system's name. Before it, the verdicts in `RULE_REVIEWS.json` are turned into a short paragraph plus a `Rule | Verdict | When | Title | Note` table in rule-number order, saved as `analysis/$system/RULE_REVIEWS.md`. Both steps belong to the `modernize-review` command.